**Adapting a Console reporting script for AWS**

A script that pulls token and cost figures with an Admin API key needs three changes to run against Claude Platform on AWS. It must switch to the platform's base URL and authentication. It must repeat its requests region by region, because each response includes only workspaces located in the AWS region of the endpoint called. It also needs AWS IAM authorization, which for the Usage and Cost Analytics API (beta) is granted through two actions named `ListAccountUsage` and `ListAccountCost`.